**Do self-started workers receive session files?**

Workers that an operator launches on their own for self-hosted Claude Managed Agents need their own way to get data in and results out. The picture differs for the other two setups. A Docker Compose stack moves files to and from sandboxes once the preview Files API is enabled, with nothing more to switch on. A Kubernetes deployment needs the Files API plus a second, explicit step. The server function in question is sandbox file copying.